On emoji, the Slack plugin's `draft-announcement` command recommends including relevant ones sparingly in a Slack announcement, with the stated aim of aiding scanning. It offers three examples, each tied to a type of content: `:mega:` for announcements, `:calendar:` for dates and `:point_right:` for action items. The guidance is one of the formatting practices that the command gives Claude for composing the text.